A birdwatching trip planner looks up recent sightings online, and its developer wants to slow those lookups in the beta workspace. The same developer also maintains a teardown routine that resets workspaces after each beta.

Both jobs use the Set Workspace Rate Limits endpoint in Claude Platform's Rate Limits API. On a `web_search` group, `tool_uses_per_second` is the only limiter type that can be set:

```json
{"limits": [{"type": "tool_uses_per_second", "value": 2}]}
```

Clearing has looser rules. A `value` of `null` removes an override so that the organization's value is inherited again, and any settable limiter type can be cleared on any `model_group`, `web_search`, or `batch` group. The teardown routine may send `requests_per_minute` with `null` to the `web_search` group, even though it can't set a number there. Clearing a type without an override changes nothing. Setting workspace limits is not available on Claude Platform on AWS.